Claude Code users who want Slack work done under their own access, much as in a session on their own credentials, get nearest to that outside channels, since channel sessions use admin-provisioned service accounts. The place to go is a one-to-one direct message with Claude Tag. There, the user's claude.ai account powers the session, and the tools available are the connectors that user added, not the channel connections set by an admin.